**`allowed_fallback_models` is missing from my Models API response**

*I'm sending the fallback-credit beta, yet the field never shows up. What am I doing wrong?*

You need a different beta. The Models API includes the list of a Claude model's permitted fallback models only when the request sends a `server-side-fallback` beta. With just a `fallback-credit` beta, the field is left out. In the API reference it appears as `beta_model_info.allowed_fallback_models` on `beta/models`.

Check your platform as well. The lookup is available on the Claude API, Claude Platform on AWS and Claude Models on Google Cloud (Anthropic managed). What comes back is the set of permitted models; the Models API doesn't publish the routing that `fallbacks: "default"` uses.